**What does a complete Skills request look like in the Python SDK?**

*Question:* I've seen fragments about containers, tools and betas, but never the whole call. Can someone show one request that gets Claude to use its Excel skill?

*Answer:* The Claude Cookbook notebook "Claude Skills for financial applications" (October 15, 2025) makes the request through the beta Messages API of the Anthropic Python SDK:

```python
MODEL = "claude-sonnet-5-5"
skills = [{"type": "anthropic", "skill_id": "xlsx", "version": "latest"}]

response = client.beta.messages.create(
    model=MODEL,
    max_tokens=4096,
    container={"skills": skills},
    tools=[{"type": "code_execution_20250825", "name": "code_execution"}],
    messages=[{"role": "user", "content": prompt}],
    betas=[
        "code-execution-2025-08-25",
        "files-api-2025-04-14",
        "skills-2025-10-02",
    ],
)
```

Here `client` is an `Anthropic` client and `prompt` is your instruction text. The `container` parameter lists the Skills, `tools` declares code execution, and `betas` names the three betas that the notebook sends.